**"Apply a formula as you learn it"**

"Apply a formula as you learn it" is a Claude Academy task in which Claude builds a blank scatter plot right in the conversation. The learner places the points, drags them, and watches what happens to the fit. It is intended for someone who can do the calculation but does not yet have a feel for it.